The sprint board for a farm-equipment troubleshooting app lists four tickets: show Claude's answer as it arrives, try again after a failed request, handle errors sensibly, and get traces of the Claude calls. The C# developer assigned to them estimates each as custom plumbing.

All four match something built into Anthropic's official C# SDK. Every Anthropic client SDK has built-in support for streaming, retries, error handling and OpenTelemetry tracing, so the tickets become a matter of using what the SDK supplies. Each SDK also provides type safety and idiomatic interfaces, meaning the client follows the conventions of its own language.

Nothing here is particular to C#. The Python, TypeScript, Go, Java, PHP, Ruby and Rust (beta) SDKs carry the same set of capabilities, so a teammate in another language can close the same tickets the same way.